`email`, `role`, `status` and `rbac_group_ids` are four fields in the example response of the Claude API's Get Invite endpoint, which retrieves an organization invite by ID. The first three hold single strings, while `rbac_group_ids` holds an array of strings. This excerpt gives their example values:

```json
{
  "email": "user@example.com",
  "rbac_group_ids": [
    "string"
  ],
  "role": "admin",
  "status": "pending"
}
```